**Q: After Claude Code finishes a group of tool calls, I'd like to tell Claude something like "run the tests before you finish," just once. How?**

Return `additionalContext` from a `PostToolBatch` hook. That event runs a single time after every tool call in a batch has resolved, and Claude Code injects your context string once before the next model call. The response looks like this:

```json
{
  "hookSpecificOutput": {
    "hookEventName": "PostToolBatch",
    "additionalContext": "These files are part of the ledger module. Run pytest before marking the task complete."
  }
}
```

The hook receives the whole batch in its `tool_calls` input, so it can tailor the message to the files or tools involved. It can also return the JSON output fields that all Claude Code hooks share.